**Q: My teammate says Claude Opus 5.5 lets you disable thinking as long as effort is low. I'm writing Java and want to confirm.**

**A:** Your teammate is describing Claude Opus 5, which accepts `ThinkingConfigDisabled` at effort `HIGH` or lower. Claude Opus 5.5 does not. On Claude Opus 5.6, Claude Sonnet 5.6 and Claude Opus 5.5, thinking is always on, and `ThinkingConfigDisabled` produces a 400 whatever the effort level. A thinking budget (`budgetTokens`) also produces a 400 on those three models.

The Claude API Java SDK gives you two equivalent options for them: leave `.thinking(...)` off the request entirely, or send the adaptive config explicitly.

```java
.thinking(ThinkingConfigAdaptive.builder().build())
```

To change how deeply these models think, set the effort level through `.outputConfig(OutputConfig.builder().effort(...))`.